While writing the feature sheet for a brewery-management add-on, a developer reaches a row labeled "zero data retention" and does not know what to enter. The add-on has Claude look at the screen and type batch numbers into a desktop inventory program.

That capability is the computer use tool on Claude Platform, and it is eligible for zero data retention (ZDR). The reason lies in where it runs: the developer's application executes every click and keystroke, and it controls where and how computer use data such as screenshots and files is stored. Restrictions apply to Covered Models.

Eligibility does not mean that nothing reaches Anthropic. The screenshot images and action requests inside an API call are still processed by Anthropic in real time, with retention for those requests governed by the API and data retention policy.